Check A9 of Anthropic's binder-gauntlet skill covers native context. It reviews the target's UniProt entry for N-glycosylation sequons, annotated glycosites, disulfides, natural variants and isoform boundaries near the binder's footprint, because a design made against a bare, truncated crystal construct can target a surface that is glycan-covered or absent on the cell. The check also re-predicts lead designs against the full extracellular region or full domain architecture, and examines the approach direction relative to the membrane and other domains.